A user who records new facts, a key document or a ruling on the merits for a litigation matter is shown the matter's present materiality classification next to every available choice and is asked whether it should change. There are four choices, written as `reserved`, `disclosed`, `monitored` and `none`. They are the values of the `materiality` field in the matter log, and the question about them is the prompt for substantive events in `/matter-update`, the event-logging skill of the litigation-legal plugin in Anthropic's anthropics/claude-for-legal repository.